Who holds the authority to accept Anthropic's terms determines how you should request zero data retention (ZDR) access for your customers on Amazon Bedrock. If you hold it, the console works: AWS opens the Verification Portal in your browser, and the AWS account must be linked there within 10 minutes. If a coworker holds it, they need something they can open themselves. The method that produces a sendable link to the portal is the AWS CLI.